# Design note: an engineering help desk agent on Claude Managed Agents

**Purpose.** Engineers ask the agent questions throughout the day. It posts in Slack, files follow-ups in Linear and checks deployment status, which only our internal app knows.

**Kickoff: conversational.** Managed Agents offers outcomes, in which the harness grades work against a rubric and iterates. They are the default when a job yields a single checkable thing such as a report, a PR, a dataset or another artifact. A help desk yields a stream of answers on a chat surface, so it starts conversationally and no answer gets its own outcome.

**Slack and Linear: MCP servers.** Third-party services connect to the agent this way. Each server implies a credential, so we record the needs now: a Linear API token for Linear MCP, plus a credential for Slack. Nobody collects them until session setup.

**Approvals on those servers.** The `mcp_toolset` permission policy defaults to `always_ask`, the policy intended for tools whose calls a person must review before they run. We keep that default, as recommended. A person therefore sees each Linear ticket request first.

**Deployment status: a custom tool.** Custom tools are appropriate only when our own app must answer the call, and this one qualifies. The definition has three parts: a name, a description and an input schema, which here takes a service name. The handler is code that we write and run in our app.

**Async tools: on.** A ticket waiting for approval should not silence the help desk. With async tools, the approval holds only its own call, and the agent keeps working and answering messages while tool calls run. They may raise cost, and we can turn them off if the spend is too high.